**`BetaRefusalFallbackHandler` in the C# Claude SDK**

`BetaRefusalFallbackHandler` is the C# form of the beta client-side refusal fallback middleware, which retries refused requests. State is created and applied like this:

```csharp
var state = BetaFallbackState.Create();
using (state.Use())
{
    // beta Create a Message call
}
```

When a non-streaming retry errors, the handler moves to the next fallback entry, and the last entry's error is raised. After a 400 error, a retry is first resent once without its credit token, provided it had a token and the entry has fields other than `model`.